Nadia runs delivery for a product group whose work items sit in Jira and whose designs sit in Figma. Her engineers now also commit Markdown specs and plans from Claude Code sessions, and people have begun asking which version to believe.

Claude Academy's AI-native SDLC playbook expects the new process to fit around what exists. Systems such as Jira, requirements tools, Figma and change boards are hard to displace, because auditors and regulators already accept them and other teams depend on them. The playbook's rule is that for each artifact the process produces, one system is named the source of truth, meaning the authoritative record, and the others hold a copy or a link. The choice can differ per artifact. Nadia could make the repository authoritative for `plan.md` while Jira stays authoritative for work items.